The last branch of the Fast Decision Tree in the Zoom plugin for Claude's Meeting SDK Web runbook deals with erratic events: "Random event behavior -> listeners attached multiple times or detached too early." In a Zoom Meeting SDK Web app showing this symptom, the runbook directs attention to the event listeners, and specifically to whether any were attached more than once or were removed sooner than they should have been.